**Q: I've got one MCP server that only runs on my laptop and another that several teammates need to reach remotely. How do I choose how each one communicates?**

This is the choice of transport. FastMCP, the high-level framework in the official MCP Python SDK, supports two main ones: stdio and Streamable HTTP. According to the Python guide in Anthropic's mcp-builder skill (anthropics/skills repository), stdio suits command-line tools, local integrations and subprocess execution. Streamable HTTP suits web services, remote access and multiple clients.

By those criteria, the laptop server fits stdio, which is the default and starts with `mcp.run()`. The shared server involves both remote access and multiple clients, so it fits Streamable HTTP, started with a call such as `mcp.run(transport="streamable_http", port=8000)`.